**Q: I've created my C++/CLI wrapper project and it's empty. How should I organize the files?**

A four-file template appears in the Zoom plugin's UI Integration Guide for Zoom Video SDK Windows, shown for an example project named `MyWrapper`:

- `MyWrapper.h` defines the managed ref class, the class that C# code uses.
- `MyWrapper.cpp` contains the implementation.
- `NativeCallbacks.h` holds the native callback classes that use `gcroot`, which lets native code keep a garbage-collector-safe reference to a managed object.
- `Stdafx.h` is the precompiled header.

The layout belongs to the guide's general wrapping patterns, which it presents as applicable to any native C++ library.